Where does each file go? A data engineer starting his first Claude Code plugin had a metadata file, a server configuration and two sets of instructions, and no folder plan. The example-plugin in Anthropic's claude-plugins-official repository lays one out:

```
example-plugin/
├── .claude-plugin/
│   └── plugin.json
├── .mcp.json
├── skills/
│   ├── example-skill/
│   │   └── SKILL.md
│   └── example-command/
│       └── SKILL.md
└── commands/
    └── example-command.md
```

Plugin metadata lives in `.claude-plugin/plugin.json`, and `.mcp.json` at the root holds the MCP (Model Context Protocol) server configuration. `skills/example-skill/SKILL.md` is a model-invoked skill that supplies contextual guidance. `skills/example-command/SKILL.md` is a user-invoked skill, meaning a slash command. The last file, `commands/example-command.md`, shows the legacy slash command format. He placed his metadata and server configuration in the first two locations and gave each set of instructions its own folder under `skills/`.